All of a backend developer's settings live in one `dotfiles` directory, and on Windows his `.ssh` folder is only a pointer into it. Does a sandbox that blocks `.ssh` miss the real keys?

Anthropic Sandbox Runtime (srt) handles this in the profile read grant of its alpha Windows support, which makes parts of the profile readable to sandboxed commands. A junction or symbolic link is never granted through or written on. Where an excluded name such as `.ssh` or `.config` is itself a link, the exclusion follows it. The target, if it is inside the profile, is excluded in its place, or becomes a directory of which only the right children are excluded, and is recorded with the grant at its real location.

Links are resolved one at a time, only while they stay on the machine's drives. A link to a network share is reported and not followed.